**Hearing about new alerts only, checked every two hours**

Suppose a team wants the alerting dashboard compared with its previous state every two hours, with a Slack post only for new items, each covering the start time, the surrounding changes and the first thing to examine. Pasting the following in the alert channel requests exactly that:

```text
@Claude every two hours, check the alerting dashboard against its last state. For anything new, post when it started, what changed around then, and what to look at first.
```

Claude Tag runs it as a routine, a standing watch that uses the channel's required Monitoring connection.